**My script calls `claude --bg` in a freshly cloned folder and exits with `Workspace not trusted`. What's going on?**

Claude Code wants you to trust a directory before `claude --bg` starts a background session in it. When you run the command from a terminal in a directory you haven't trusted, the workspace trust dialog appears first. Accepting it starts the session, and declining makes Claude Code exit without starting one.

A script is a place where no dialog can appear, so the command exits with the `Workspace not trusted` error instead of asking. One way to trust the folder is to run `claude agents` there from a terminal and accept the dialog, which saves trust for the workspace. That command opens agent view, which is in research preview.